**Turning on the package repositories a Zoom meeting app build needs on CentOS 9**

Making the necessary repositories available on a CentOS 9 machine takes two dnf commands. A developer runs `sudo dnf config-manager --set-enabled crb` and then `sudo dnf install epel-release epel-next-release`. Within the CentOS 8/9 dependency list, this pair is tagged for version 9 specifically. The instructions belong to the Zoom Meeting SDK setup described in the partner-built Zoom plugin's Linux reference, in the anthropics/knowledge-work-plugins repository.